"Call-now, fetch-later" describes sending a request at one moment and retrieving its result at a later one. SEP-1686 (created 2025-10-20) set out to make this pattern possible in the Model Context Protocol (MCP) across all requests, not just tool calls, by augmenting those requests with a new building block. That building block is the task primitive, and the pattern is available only with servers that support it. It shipped as experimental in the `2025-11-25` specification.